A load balancer with a short timeout can close an MCP (Model Context Protocol) connection while a user is still answering a request that the server nested inside a client request. On Streamable HTTP, the recommended defense, at SHOULD level, is a transport-level SSE keepalive, which holds the connection open and resets timers. Sending `ping` requests is an optional extra, at MAY level, for checking responsiveness at the protocol level. Both points come from the timeout guidance in SEP-2260, created on 2026-02-16.